The `allow` attribute on the Zoom Cobrowse iframe in the example agent portal of the partner-built Zoom plugin (anthropics/knowledge-work-plugins) names five features, each followed by `*`: autoplay, camera, microphone, display-capture and geolocation. This iframe is where a support agent's co-browsing session with a customer appears, and the example sizes it at 1024 by 768.

```html
<iframe 
  id="cobrowse-frame"
  width="1024" 
  height="768"
  allow="autoplay *; camera *; microphone *; display-capture *; geolocation *;"
></iframe>
```